**`ant beta:worker poll` and `ant beta:worker run`: which runs where**

These two `ant` CLI commands split the work in the Claude Managed Agents (beta) spawn-script setup for self-hosted sandboxes. `ant beta:worker poll --on-work` lives on the host, claims work and calls your script. `ant beta:worker run` lives inside the sandbox image as its entrypoint. When the sandbox starts, the `run` process takes the session details from environment variables, handles that single session and then exits.

```bash
# On the host
ant beta:worker poll --on-work ./spawn.sh
```

```dockerfile
# In the sandbox image
ENTRYPOINT ["ant", "beta:worker", "run"]
```